**Q: A few teammates want visibility into the agent we built with launch-your-agent. What can it give us short of a full product?**

Anthropic's launch-your-agent skill for Claude Code calls this option an internal surface. The agent-overview page that the skill generates doubles as a minimal spec and status view of your Claude Managed Agents build. When it suits the need, the skill also offers a generated interface as a tailored extension. That can be graphical output, a results viewer over the Files/Sessions API, or a way to interact with the agent. Claude Code builds it in a follow-up session, so it counts as v1 work and is not part of v0, the first version.